# The Code of Conduct for claude-tag-plugins

The GitHub repository anthropics/claude-tag-plugins holds plugins that connect @claude to common SaaS services, one plugin per service. Its community rules are kept in `CODE_OF_CONDUCT.md`, a document adapted from version 2.0 of the Contributor Covenant. The Community Impact Guidelines in it, which determine the consequences for violations, were inspired by Mozilla's code of conduct enforcement ladder.

## The pledge

Members, contributors and leaders pledge to make participation a harassment-free experience for everyone. That commitment holds regardless of age, body size, visible or invisible disability, ethnicity, sex characteristics, gender identity and expression, level of experience, education, socio-economic status, nationality, personal appearance, race, religion, or sexual identity and orientation. They also pledge to act and interact in ways that contribute to an "open, welcoming, diverse, inclusive, and healthy community."

## The standards

Two lists of examples make the pledge concrete. Behavior that contributes to a positive environment includes showing empathy and kindness, respecting differing opinions, viewpoints and experiences, and giving and gracefully accepting constructive feedback. It also includes accepting responsibility for mistakes, apologizing to those affected and learning from the experience, as well as focusing on what is best for the overall community and not just for individuals.

The examples of unacceptable behavior begin with sexualized language or imagery and sexual attention or advances of any kind. They continue with trolling, insulting or derogatory comments, personal or political attacks, and harassment, whether public or private. Publishing someone else's private information, such as a physical or email address, is unacceptable without that person's explicit permission. The list closes with a general category: other conduct that could reasonably be considered inappropriate in a professional setting.